When two business units each need their own contract with Anthropic, a company cannot plan Claude Enterprise as a single rollout. Each contract gets its own organization, meaning its own boundary around members, groups, settings, and data, and the five rollout decisions are worked through again for each one. This pattern is a split along contract lines. Units that merely need to be separate cost centers on a shared bill do not meet the condition.